"Embed AI in the app" and "have the app call Claude" are two phrasings to use when asking Claude to build or update an artifact, meaning an interactive app made in the conversation. Either request tells Claude that the tool should reason and not just display content. Artifacts can call Claude directly, so the resulting app can analyze saved items or generate personalized suggestions for its user.